A diabetes clinic manager reviewing extracted results spots an HbA1c of 72% and asks whether anything is meant to catch a figure like that. In the clinical-note-extract skill from Anthropic's anthropics/healthcare GitHub repository, default plausibility ranges apply when the schema omits `range`. HbA1c has a range of 3–20%, and eGFR has a range of 1–200 mL/min/1.73m². The three lung-function measures, FEV1 % predicted, FVC % predicted and DLCO % predicted, each have a range of 5–150%. The skill calls these sanity bounds, not normal ranges: a result inside them can still be clinically abnormal. A value outside them is almost certainly a unit or transcription error and should be flagged, not dropped, which is how the 72% reading would be treated.